Path A in the claude-for-manufacturing geometry estimate is for text specifications with no drawing. The model is built with the same calls as path C2, the drawing-based path, but every dimension and tolerance is marked `from_text`. The `origin` is `built_from_text` or `hand_entered`. A path A estimate supports a ROM (rough order of magnitude) only, and never a firm quote.